A developer runs a screenwriting assistant on the Claude API. Now and then a writer asks for help with a tense scene and the model declines the request. The developer's current fix is an error banner asking the writer to try again, which stalls the session.

Claude Platform has a pattern for this case: retrying a refused request on another model from the application's own code. A refusal is a request that the model declines to answer. The pattern has three steps. First, the application detects the refusal itself. Second, it sends the request to a second model. Third, it keeps the conversation on that second model. For the screenwriting tool, the writer's follow-up messages about the scene go to the model that received the retry, and the banner is replaced by a second attempt.